Volunteers and consultants once helped carry the financial due diligence workload at the United Way of Greater Philadelphia and Southern New Jersey, since the internal team could not cover the whole portfolio alone. IT Manager Sabra Williams said the team later did the work quickly on its own, "saving us significant time and money." She credited Grant Guardian, the tool that the Patrick J. McGovern Foundation built with Claude.